**Worked example: a reporting-model PR in Anthropic's analytics setup**

Suppose an engineer changes a reporting model. The steps below apply the practices Anthropic's data team described on June 3, 2026 for its Claude-based analytics agent, whose skills are folders of markdown read on demand.

1. **The hook checks the diff.** Skill files live in the same repo as the transformation models. If the PR touches no skill file, a code-review hook flags it, and the engineer updates the doc. Roughly 90% of the team's data-model PRs included a skill change in the same diff at publication.

2. **CI re-runs affected evals.** The team recommends wiring the eval suite into CI for this purpose. Because evals against live data go stale when the number moves, ground truth should be pinned to a snapshot date, written against a stable fact table, or graded on the agent's query.

3. **The edit is measured.** A meaningful skill edit gets a before/after run on the relevant eval slice, and the engineer puts the delta in the PR description. Larger structural choices, such as merging two skills, follow the ablation method: a fixed offline eval set, exactly one component varied, pass rates compared, one hour per run.

4. **Results are stored.** Each run lands in a warehouse table with skill version, git SHA, model ID, per-assertion pass/fail, token count and wall-clock time. "Did that change help?" is then answerable by a query, and slow regressions show up in the time series.

5. **The merge propagates.** From the canonical data repo, the skill syncs to a plugin marketplace (IDE users) and cloud-storage blobs (hosted apps reading a single file), and is served as resources over MCP. With no hardcoded repo paths or surface-specific namespaces, it is meant to answer the same way in Slack, the IDE, a dashboard tool and standalone sessions.